**Analysis context attached to legacy file reads**

Each time Claude opens a file in `legacy/<system>/`, even one reached through a symlink, the code-modernization plugin's early-access pane can supply earlier findings about it, visible to the model alone. Those findings are whether the file is already transformed, which rules a reviewer disputed, which `BUSINESS_RULES.md` rules cite it (limited to the lines just read when only a window was read), the business flows passing through it, and its callers, callees and data stores from the map. This Claude Code plugin feature is called X-ray reads.